Under the title "Cloud platform pricing", Anthropic's documentation holds the company's own pricing details that are relevant to Claude on Amazon Bedrock. Developers who call Claude on the `bedrock-runtime` endpoint, through the `InvokeModel` or `Converse` API, can read it alongside two references from AWS: the Amazon Bedrock pricing page (https://aws.amazon.com/bedrock/pricing/) and the Bedrock pricing guide in the AWS documentation (https://docs.aws.amazon.com/bedrock/latest/userguide/bedrock-pricing.html).